**Who gave the opening keynote at Code with Claude in Tokyo, and when?**

The agenda for Anthropic's Code with Claude event in Tokyo scheduled the opening keynote for 09:00–10:00 on the main stage. It listed four speakers, all from Anthropic: Angela Jiang, Cat Wu, Dianne Penn and Katelyn Lesse. The keynote was the first session of the day, placed after check-in and breakfast (08:00–09:00) and before a morning break from 10:00 to 10:30. Nothing else was scheduled during that hour; the parallel sessions began at 10:30.